**The design system comes first in a Claude Design rollout**

A design system in Claude Design captures an organization's brand, typography, color palette, and component patterns, and it keeps each project true to them. Having an experienced designer set it up is the single most important step before a rollout on a Team or Enterprise plan. The sequence is design system setup first, then broader access. Turning on Claude Design without one gives the team functional but generic output.